**Q: New to MCP here. What options do I have for choosing which updates my client hears about from a server?**

A: In Model Context Protocol (MCP) version 2026-07-28, a client makes that choice with a `SubscriptionFilter`, which it passes as `notifications` in a `subscriptions/listen` request (the request that opens a long-lived notification channel). The filter has four fields, all optional:

```ts
interface SubscriptionFilter {
  toolsListChanged?: boolean;
  promptsListChanged?: boolean;
  resourcesListChanged?: boolean;
  resourceSubscriptions?: string[];
}
```

Three are booleans that cover changes to the server's tool, prompt and resource lists. The fourth, `resourceSubscriptions`, is different in kind: it is an array of strings holding the URIs of individual resources whose updates you want. Include only the ones you need, since the server must not send types that you did not explicitly request.